Olivia maintains the React component library at Acme. She wants those components available on claude.ai and has been thinking of describing each button and card by hand.

Claude Code's bundled `/design-sync [hint]` skill publishes a repo's React design system to claude.ai as a Design System artifact. She runs it in a session in that repository and can optionally name the design system:

```
/design-sync Acme DS
```

Publishing an artifact requires Claude Code v2.1.329 or later and a session that meets the skill's requirements; otherwise the sync stops. The command is unavailable on third-party providers and through a Claude apps gateway, so a colleague who reaches Claude by either of those routes cannot run it.